Hive inspection records for a beekeeping cooperative sit on an MCP server, a remote service with tools at a web address. Writing the Go client, the cooperative's developer pasted that address into every field that seemed related to the server, including the toolset's `MCPServerName`.

The Claude API's MCP connector (beta) treats address and name as separate values. The Go SDK type `anthropic.BetaRequestMCPServerURLDefinitionParam` has a `URL`, such as `https://mcp.example.com/mcp`, and a `Name`, such as `my-server`. The toolset entry in `Tools` repeats the `Name` in `MCPServerName`, so the address appears only in the definition.

```go
MCPServers: []anthropic.BetaRequestMCPServerURLDefinitionParam{
    {URL: "https://mcp.example.com/mcp", Name: "my-server"},
},
Tools: []anthropic.BetaToolUnionParam{
    {OfMCPToolset: &anthropic.BetaMCPToolsetParam{MCPServerName: "my-server"}},
},
```

Both entries are required on `client.Beta.Messages.New`, and the request enables the beta with `anthropic.AnthropicBetaMCPClient2025_11_20` in `Betas`.